**Briefing: the Zoom plugin's video-sdk/linux skill**

The partner-built Zoom plugin in the GitHub repository anthropics/knowledge-work-plugins includes a skill named `video-sdk/linux`, stored at `partner-built/zoom-plugin/skills/video-sdk/linux/SKILL.md`. It gives Claude guidance for developing with the Zoom Video SDK on Linux, covering C++ headless bots, applications that capture or inject raw audio and video, custom interfaces built with Qt or GTK, and Docker support. Its front matter sets `user-invocable: false` and lists six triggers: "linux video sdk", "zoom linux", "raw data linux", "qt zoom", "gtk zoom" and "virtual audio linux".

The skill describes the SDK as a C++ library optimized for eight purposes:

- headless bots, which need no display and have Docker/WSL support
- raw data access, meaning capture of YUV420 video and PCM audio
- raw data injection through a virtual camera or mic
- capturing or injecting screen-share data
- recording sessions to Zoom cloud
- live streaming to RTMP endpoints
- live transcription, which is real-time speech-to-text
- Qt/GTK integration

In its feature table, the skill marks Linux support as full for session management, raw PCM audio, virtual camera/mic, cloud recording, live streaming, live transcription, the command channel and chat.

Developers new to the Video SDK are given four documents to read in order. The SDK Architecture Pattern comes first and presents a universal 3-step pattern for any feature. The Session Join Pattern follows, then Raw Data vs Canvas, and finally Raw Video Capture, which deals with YUV420 frames. Among the reference material, the Singleton Hierarchy is a 5-level navigation map of the SDK.